Each current tool type of the Claude API code execution tool builds on the one before it. `code_execution_20250825` supplies Bash commands and file operations. `code_execution_20260120` layers on REPL state persistence and programmatic tool calling from within the sandbox, meaning sandboxed code can call the request's other tools; Claude Haiku 4.5 has neither feature. `code_execution_20260521` runs on the same runtime as `code_execution_20260120` and changes the tool description that Claude reads.